RingCentral Phone, a plugin on the Claude marketplace, covers six kinds of everyday checking, according to its listing. A user can catch up on missed calls, search SMS conversations, review voicemail and message details, check call recordings or AI notes, look up contacts, and see user presence. The listing says all of this happens without jumping between tools.